Someone who wants context to carry across Claude chats without maintaining anything by hand has an option that builds up on its own during ordinary work. Its cost is oversight: since Claude rather than the user picks the contents, the user has to look through them periodically. This low-effort option is Claude's memory, and it stands in contrast to a folder of files that the user keeps current personally.